The Claude Skills Cookbook, Anthropic's guide to Claude's Skills feature, names four key features. Alongside progressive disclosure (skills loading only when needed), it lists a Financial Focus, meaning real-world examples for finance and business analytics. It also lists Custom Skills Development, which teaches readers to build and deploy their own skills, and Production-Ready Examples, which it describes as "Code you can adapt for immediate use."